**Worked example: finding Klaviyo plugin tools for a campaign task**

Suppose a marketer has added the Klaviyo plugin from the Claude marketplace and wants to review earlier campaigns and then prepare a new one. The plugin's listing gives the names of its tools, so the matches below are read from those names.

*Looking back at earlier campaigns.* The relevant campaign tools are `get_campaigns`, `get_campaign` and `get_campaign_report`. For events and metrics, the plugin lists four more: `get_events`, `get_metrics`, `get_metric` and `query_metric_aggregates`.

*Checking lists, segments and flows.* Each of these areas comes as a pair with a plural and a singular name. Lists have `get_lists` and `get_list`, segments have `get_segments` and `get_segment`, and flows have `get_flows` and `get_flow`.

*Gathering context and material.* Three standalone tools fit this stage. `get_account_details` concerns the account, `get_catalog_items` concerns catalog items, and `upload_image_from_url` is named for uploading an image from a URL.

*Building the new campaign.* Two campaign tools remain. One is `create_campaign`, and the other is `assign_template_to_campaign_message`, whose name describes attaching a template to a campaign message.

This walk-through touches all five of the plugin's campaign tools: `get_campaigns`, `get_campaign`, `get_campaign_report`, `create_campaign` and `assign_template_to_campaign_message`. It also covers the four event and metric tools, the six flow, list and segment tools, and the three standalone tools, for 18 in total.